A high school teacher uses claude.ai for two very different jobs: rewording short notices to parents and working through a full semester's lesson plan. He wishes he could say how much work each reply deserves, and he does not write code.

Anthropic added a control for this with the release of Claude Opus 4.8. It lets a person choose how much effort Claude puts into a response, and it appears in both claude.ai and Cowork. To find it, he looks next to the model selector, the menu where a Claude model is chosen, and picks the amount of effort he wants for the job at hand.

His subscription level is no obstacle, because the effort control is available on all plans.